Oskar is a consultant whose client decks always share one skeleton. He attaches a blank outline whenever he asks Claude for slides, and he would like the outline stored with his saved instructions.

A custom skill, a folder with a `SKILL.md` file of instructions that Claude loads for matching tasks, has a place for it: the optional `assets/` folder. It holds templates, images and data files that Claude copies or fills in rather than reads for guidance. Oskar saves his outline as `assets/slide-template.md`:

```markdown
# [Deck title]
## Agenda
## [Section 1]
## [Section 2]
## Next steps
```

A step in `SKILL.md` then tells Claude to begin there:

```markdown
3. For slides, start from `assets/slide-template.md`.
```

Background that Claude should read for guidance goes in `references/` instead.